"AI Fluency: Framework and foundations" is listed under "Start here" in Claude Academy's AI Fluency collection. It teaches learners to collaborate with AI effectively, efficiently, ethically, and safely. The method it uses is the 4D framework, named for its four parts: Delegation, Description, Discernment, and Diligence.